A ferry operator's timetable bot still runs on Claude Haiku 3. A colleague recently moved a different service from Claude Haiku 4.5 to Claude Haiku 5.5 and offers her task list, saying it should cover everything.

Her list is necessary but incomplete. Messages API code starting from Claude Haiku 3.5 or earlier makes all the changes required from Claude Haiku 4.5, such as replacing the model ID, recounting tokens, and removing `temperature`, `top_p` and `top_k`. It then has extra work:

- Handle two stop reasons, the `stop_reason` values that say why a response ended: `refusal` and `model_context_window_exceeded`.
- Review the prompts.
- Where tools are used, move from `code_execution_20250522` to `code_execution_20250825` or later, move the text editor tool to `text_editor_20250728`, and allow for trailing newlines when matching tool call strings exactly.